`1Gi` is the memory limit that the egress gateway of self-hosted Claude Managed Agents needs on Kubernetes. With less, it can run out of memory and cut off your sandboxes. On an upgrade from 0.17.0 or earlier, set `egress.gateway.resources.limits.memory` to `1Gi` in either of two cases: you pass `--reuse-values`, or your sandbox values file specifies a lower limit.